**Scheduled GitHub reviews for a solo developer, with no scheduler to run**

A developer working alone may want regular reviews of personal GitHub repositories without maintaining cron jobs or a review environment. In that case a self-scheduled Claude Agent SDK reviewer asks for more upkeep than the person wants. The managed option takes a prompt, the repositories and any connectors a single time, and Claude does the running on managed infrastructure. This feature is Claude Code routines. Its conditions on August 26, 2026 were research preview status and availability on Claude subscription plans.